Two weeks are blocked out on a language school's engineering calendar for "rewrite all prompts." The school's essay feedback tool is moving from Claude Opus 4.7 to Claude Opus 4.8, and the lead developer expects to start from scratch.

Much of that time has a better use. Claude Opus 4.8 performs well on existing Claude Opus 4.7 prompts without changes, so the current prompts can be carried over as they are and tuned only where a behavior calls for it.

The thing to experiment with actively is the effort parameter, which trades intelligence against token spend, speed and cost. Effort is likely to be more important for Claude Opus 4.8 than for any prior Opus. The team can run sample essays at several levels and compare, keeping in mind that most intelligence-sensitive use cases call for a minimum of `high`.